Retention of the Access Transparency transparency log (beta) has no end date. Anthropic deletes no entries, and the log survives both an organization's exit from Access Transparency and the deletion of the organization itself, since removed entries are the very thing the log is built to detect. Entry bundles store each event's leaf fields (the fields serialized into the log), so those last as long as the log does. The Compliance API Activity Feed differs: Access Transparency events there follow the feed's retention of 6 years.